Sofia published an approved list of MCP servers and allowed actions for Claude Code at her media company. A developer then added a personal server and a few extra allow rules, and those worked too.

In Claude Code managed settings, a developer can add entries to lists such as `permissions.allow` and `allowedMcpServers`. To prevent that, Sofia deploys the list's `allowManaged*Only` key wherever the list has one:

```json
{
  "allowManagedPermissionRulesOnly": true,
  "allowManagedMcpServersOnly": true
}
```

The MCP lock blocks servers only when a managed source or parent settings (those passed by an application that launches Claude Code) supply an `allowedMcpServers` list, so she keeps her list in the policy.

One follow-up step matters. With `allowManagedPermissionRulesOnly` set, Sofia must also move the deny and ask rules her organization relies on into managed settings, rather than leaving them in user, project or local files.